Step 1.5 of `tres-erp-rule-suggestions`, a skill in the TRES Finance plugin for Claude Code, is the presync report, marked optional but recommended. It comes after Claude has fetched the organization's wallets, chart of accounts and existing ERP rules through the tres-finance MCP server. At that point the skill tells Claude to offer an export rather than run one unasked. The user may give a start and end date or choose all-time. The resulting report shows how the current rules map transactions to accounts and brings any gaps to the surface.